Zero data retention, when an organization or workspace uses it, can lead the Claude Messages API to leave out images returned by Model Context Protocol (MCP) tools. Access Transparency and customer-managed encryption keys can do so too. This concerns the MCP connector's image beta, enabled with `mcp-client-2026-11-21`. The three settings are cases where an image may be omitted, not cases where it always is, and an omitted image is replaced by a `text` block while the response carries on.